Developer onboarding that once took weeks was shortened to 1-2 days, an Anthropic customer case study reports. The company credited with that result is Augment Code, a software development tool maker using Claude on Google Cloud. Its Chief Scientist, Guy Gur-Ari, made the matching claim that a day or two was now enough to complete tasks a developer would have needed weeks to learn.